**Three IDs on my clipboard, no labels**

*I copied IDs starting with `svac_`, `wrkspc_` and `fdis_` while setting up Claude Workload Identity Federation. Which goes where in the federation rule?*

The prefix tells you the resource type, and each type has one field. An ID starting `fdis_` is a federation issuer and belongs in `issuer_id`. One starting `svac_` is a service account, which goes in `service_account_id` inside the `target` object. The `wrkspc_` value identifies a workspace and fills `workspace_id`. In the rule's JSON, those fields look like this:

```json
"issuer_id": "fdis_...",
"target": { "type": "service_account", "service_account_id": "svac_..." },
"workspace_id": "wrkspc_..."
```